An IT lead, Garrett, has been asked to explain to his department what happens between typing a question and receiving a combined answer from many company tools. He wants to name the parts that do the work.

In Anthropic's Enterprise Search plugin, three skills power the search experience: Search Strategy, Source Management and Knowledge Synthesis. Skills are among the components that plugins in the knowledge-work-plugins repository bundle, alongside connectors, slash commands and sub-agents.

Garrett can describe the division of labor briefly. Search Strategy breaks a natural language question into targeted searches for each source. Source Management knows which MCP sources, meaning the connected tools, are available and handles rate limits. Knowledge Synthesis combines results from multiple sources into a coherent answer and attributes them. Together they cover forming the queries, keeping track of the tools and assembling the reply.